**The customer heard nothing after a Console unlink**

Silence is expected here: Anthropic sends no email when you click **Unlink** in the Claude Console. It emails the customer's Admin and Billing members only for the other kind of unlink you can make, from your back end through `auth.claude.com` or through the Claude API. Even then, sending and delivery are not guaranteed. Your own message to the customer is therefore needed whichever way you unlink them in Linked billing, part of the Claude Platform OAuth beta.